**Q: Does the setting for when Claude reviews a PR change how much we pay?**

Yes. In Code Review for Claude Code (Team and Enterprise plans), each repository has a review trigger, set in the **Review Behavior** dropdown, and it affects total cost:

- **Once after PR creation** runs once per pull request.
- **After every push** runs on each push, which multiplies the cost by the number of pushes.
- **Manual** incurs no cost until someone comments "@claude review" on the PR.

Each review averages $15–25 and is billed on token usage through usage credits. After every push runs the most reviews and costs the most, while Manual suits high-traffic repositories where you want to select which PRs get reviewed.